**Memory version `operation` field: what values should my switch statement handle?**

Three: `created`, `modified` and `deleted`. In Claude Managed Agents (beta), a memory version is the immutable snapshot (`memver_...`) recorded for each mutation of a memory, meaning a text document in a persistent memory store. Its `operation` field says which kind of mutation produced the snapshot.

Watch the spelling of the middle value. The endpoint that changes a memory is named UpdateMemory, but the operation value is `modified`, so a branch that matches on "updated" will never fire. The same field works as a filter on `GET /v1/memory_stores/{memory_store_id}/memory_versions`, so you can ask for only the `deleted` versions, for example.